**Token refresh for MCP servers connected to Claude**

Token refresh is how Claude handles an expired OAuth access token for an MCP (Model Context Protocol) server: when the access token expires, Claude refreshes it. The server has a part to play, because its token endpoint must meet Claude's token refresh requirements. Developers using OAuth should review this along with specification version, client registration, and redirect URI.